**We replaced the proxy certificate on our Claude Enterprise MCP tunnel with one that lists hostnames individually. Any consequence when we add a route?**

Yes. A new route brings a new hostname, and the proxy's server certificate has to cover it. A wildcard certificate, such as the one from the setup component, already does, so no renewal is needed in that case. Yours is not a wildcard, which means you must renew the server certificate with one that also covers the new hostname.

This check is the first step of adding a route, ahead of mapping the name to the MCP server, and it applies on each cluster or host that runs the tunnel stack.